An engineering lead downloads the organization's full skill report each week, then deletes rows by hand until only the activity of one team in two products remains.

The Claude API's Get Skill Usage endpoint, open to Claude Enterprise organizations with a `read:analytics` API key, can narrow results itself through `filter[]` entries written as `dimension:value`:

```
GET /v1/organizations/analytics/skills?filter[]=product:claude_code&filter[]=product:cowork&filter[]=rbac_group_id:{id}
```

Repeating a dimension means OR, and different dimensions combine with AND. This request therefore matches Claude Code or Cowork usage, and only by members of the given RBAC group. The supported dimensions are `product`, `rbac_group_id`, `share_status`, `skill_name` and `user_id`; any other dimension returns 400. A request may carry up to 100 filter entries.